**Is sending the identity provider through the tunnel mandatory for Claude Enterprise MCP tunnels, or only in some cases?**

Only in some cases. What matters is where the MCP server's OAuth authorization server (your identity provider) can be reached from. If only your company's network can reach it, members can't complete sign-in from Claude, even though the MCP server itself is tunneled. The fix is to carry Claude's calls to the authorization server through the MCP tunnel as well.

You can skip the setup when all three of these hold: the authorization server is public, the endpoint URLs that it publishes are public, and no source-IP allowlist on it blocks Anthropic.